**Departments already live in Okta**

Ingrid manages identity systems at an engineering consultancy. Every department is already defined in Okta, and she doesn't want to retype those lists into Claude. She also needs a small pilot team that exists nowhere in Okta.

Groups for role-based permissions in Claude Enterprise can come from either place. An admin can create them manually in Claude, sync them from an identity provider (IdP) via SCIM, or use both methods simultaneously. Ingrid can therefore sync the departments from Okta and build the pilot group by hand in Claude.

One prerequisite applies to the synced groups. Using IdP groups from Okta, Entra ID or another provider requires SCIM directory sync to be configured, so Ingrid should confirm that it is set up before she plans roles around those groups.